**Metric, time period and the right thread**

Two details belong in a request for a figure from the data warehouse: the name of the metric and the period of time to measure. The place to send it is the thread in which the team is already talking about the topic, and that holds for every new number that comes up. These are the steps for using Claude Tag, the @Claude that a team adds to a channel, after it has been connected to the warehouse.